Sam maintains a Windows bot that joins Zoom meetings, and its sign-in token has gone stale. He has Node.js on hand and needs to produce a fresh one.

The Zoom plugin in Anthropic's knowledge-work-plugins repository shows how to regenerate a Zoom Meeting SDK JWT with the `jsonwebtoken` package. The call to `jwt.sign()` is signed with the SDK secret. In the payload, `appKey` is the SDK key, `iat` is the current Unix time in seconds, and both `exp` and `tokenExp` are the current time plus 7200 seconds, which is 2 hours.

```javascript
const jwt = require('jsonwebtoken');
const token = jwt.sign(
  { 
    appKey: 'YOUR_SDK_KEY',
    iat: Math.floor(Date.now() / 1000),
    exp: Math.floor(Date.now() / 1000) + 7200,  // 2 hours
    tokenExp: Math.floor(Date.now() / 1000) + 7200
  },
  'YOUR_SDK_SECRET'
);
```

Sam replaces the two placeholders with his app's key and secret.